Grace manages a gardening forum's volunteer moderators. Before she supports automated screening, she wants to know how often it errs and what someone must change when it does.

Anthropic's "Content policy enforcement with Claude" cookbook reports a result on its own data: the pipeline gets 21 decisions right on the 22 labeled samples across its three domains, which are ad creatives, product listings, and comments and reviews.

The single miss is a comment that the cookbook calls "genuinely borderline". A new account links to its own blog, and the post may or may not be promotional. The notebook `guide.ipynb` walks through why the miss happens and how to fix it. The fix is to sharpen one field description in the schema, which defines the fields Claude extracts from each submission. The rules and the engine stay unchanged.